**Guidance for approvers of role requests**

You have been asked to approve who joins the groups mapped to roles on our self-hosted Claude Managed Agents server. The server derives a role from the groups in a caller's identity provider token, using entries like these:

```yaml
roles:
  - group: cma-admins
    role: admin
  - group: "eng-*"
    role: developer
```

The built-in roles are `admin`, `developer`, and `user`. Someone who matches several entries receives the highest, so adding a person to `cma-admins` overrides any lower mapping.

**"I need `developer` to build agents."** Approve `user`. Both roles can work with the agents, skills, sessions, vaults, and memory stores that the caller created, and both can list, read, and run sessions in environments.

**"I need to set the metadata that gets forwarded."** This is where the roles diverge, on a server that passes session metadata to other services through request headers or agent tokens. A `user` who sets one of those keys receives `403`, and a `developer` may supply any value. Approve `developer` only for people you trust to choose values that downstream services might depend on.

**"I need to create an environment."** Creating, changing, and deleting environments, and creating their keys, takes `admin` or the server API key, which remains an administrator credential. Before approving, consider that an administrator can start a session with any user's vault. Ask whether this person's group is trusted with every user's MCP tokens.

**"Map `ops-*` to `admin`."** Decline, because `admin` belongs on exact group names.

If a request involves Google or GitHub Actions tokens, the entries above are unsafe. Those providers use one issuer URL for all customers, so outsiders can obtain a token for our audience.